A team building a meal-planning app wrote a helper that measures prompt size before each request to Claude. The helper has one model name typed into it, while the code that generates the meal plans reads its model from a config file. After a config change, the two no longer match.

That mismatch matters. Token counts from the Claude API's `count_tokens` endpoint (`POST /v1/messages/count_tokens`) are model-specific, so the counting request should carry the same model ID that will be used for inference, meaning the call that actually produces the response. Keeping the ID in one shared place prevents drift. In the Anthropic Python SDK:

```python
from anthropic import Anthropic

MODEL = "claude-opus-5-6"  # also used for the inference call
client = Anthropic()

def prompt_size(text: str) -> int:
    return client.messages.count_tokens(
        model=MODEL,
        messages=[{"role": "user", "content": text}],
    ).input_tokens
```